Zoom OAuth error 4711 has the message "Refresh token invalid." The OAuth error reference in the Zoom plugin for Claude attributes it to scopes: those on the token do not match those on the client. To resolve it, the developer verifies that no mismatch exists between the token's scopes and the client's scopes. In the file's quick reference table, the symptom is labeled "Token scope mismatch (4711)".